Under forced tool use, where `tool_choice` is of type `tool` or `any`, a response from a model that accepts it, such as Claude Opus 5, opens directly with the `tool_use` block. No explanation comes before the call, even when the prompt requests one; Anthropic's testing suggests that performance isn't reduced by this. Claude also skips thinking, so no `thinking` block appears. Claude Fable 5.2 and 5.1, Mythos 5.2 and 5.1, Opus 5.6 and 5.5, and Sonnet 5.6 and 5.5 return a 400 error instead.